**Q: First bill from a vendor that isn't in my books yet. What does the ap-processor skill do?**

When no ledger record exists for a vendor, the ap-processor skill in Anthropic's Small Business plugin tells Claude to propose creating one with the remit-to (payment destination) details from the bill and to ask the owner. One step comes before the record is created: bank or remit-to details on a first bill are confirmed by phone, on a number the owner finds themselves and not one taken from the bill. The skill cites the plugin's shared `untrusted-content.md` file for that rule, and it notes that a vendor created by mistake becomes a cleanup job for the bookkeeper later.